Containment aims to stop the damage from nonconforming parts, and it takes place before the root cause is known. What matters is how urgent each location is, so urgency decides the sort order of the containment table and ease of finding the parts does not. Three `urgency` values exist: `immediate`, `same_day` and `routine`. Alongside the value, each entry states an action and leaves the owner blank so one can be assigned. This layout is prescribed by `ncr-writeup`, the nonconformance report skill in Anthropic's Claude for Manufacturing plugin.